Logged in to a remote server with only a terminal, a developer on a vinyl-record pricing tool wants to look over the available models. The response is long and nested, and he would like to fold away the parts he doesn't care about and jump to a word.

The `ant` CLI, the command-line tool for the Claude API, includes an interactive explorer: a fold-and-search TUI (text user interface) made for browsing large responses. He can open it explicitly:

```bash
ant models list --format explore
```

Three controls cover its use. The arrow keys expand and collapse nodes, `/` begins a search, and `q` exits. List and retrieve commands already open the explorer by default when they are connected to a terminal, so `--format explore` is the way to ask for it by name.